Six or more past exams make a strong sample for forecasting a law school exam; between 3 and 5 make a moderate one; anything under 3 is thin. A student who shares four old exams from a professor would therefore get a moderate rating, while one who shares two would get thin. These thresholds set the sample-confidence label used by `exam-forecast`, a skill of the law-student plugin in Anthropic's claude-for-legal GitHub repository.